Claude Models on Google Cloud (Anthropic managed) and Claude Platform on AWS share a restriction on workspace spend limits. A workspace spend limit is a cap on a workspace's monthly spending. On these two platforms, it is unavailable for the default workspace, which is the workspace every organization has and which cannot be renamed, archived or deleted.